A developer at a small education startup has a stack of AI-written lesson plans and a long list of things to check in them. She wants a way to sort those checks so that a failure tells her what kind of problem she has.

The evaluation rubrics in Anthropic's k12-teacher-skills GitHub repository, developed jointly by Learning Commons and Anthropic, organize their criteria with the P/R/O/M framework. Every criterion falls into one of four buckets: `P` (Pedagogy), `R` (Rigor), `O` (Output/Formatting) and `M` (Model Scaffolding).

Each rubric is a CSV file, and its `Bucket` field holds one of those four categories. The `ID` field gives each criterion a unique identifier such as `P1` or `R3`. Because criteria score independently, a failing `R2` tells her something specific about cognitive demand instead of labeling the whole lesson as bad.